The string beginning `sk-ant-api01-` that claude.ai displays at the end of key creation won't be shown in full a second time, so it belongs in your secrets manager immediately. Permissions are just as final: a scope left unselected at creation cannot be attached afterward, so list what the program requires beforehand. Both rules apply when you create an Enterprise Admin API key to replace an older one in a Claude Enterprise organization.